**From token counts to dollars**

Suppose a Claude Opus 5.5 call on the Claude API uses 10,000 input tokens, 1,000 output tokens and no cache writes or reads. At the October 16, 2026 list prices of $4.00 and $20.00 per million, the estimate is $0.06, or $0.12 in fast mode. The rule weights each of the four counts (input, cache write, cache read, output) by its model-specific rate, sums them, divides by 1,000,000 and doubles for fast mode.

```python
usd = (10_000 * 4.00 + 0 * 5.00 + 0 * 0.20 + 1_000 * 20.00) / 1e6  # 0.06
fast_usd = usd * 2.0  # 0.12
```

The Claude Cookbook's latency optimization notebook implements this calculation as `Config.dollars()`.